**Importing agent definitions from a spreadsheet into Claude Managed Agents, and some cells are long. What should I truncate to?**

These are the CreateAgent length limits in Managed Agents (beta):

| Field | Required | Limit |
| --- | --- | --- |
| `name` | Yes | 1-256 characters |
| `description` | No | Up to 2048 characters |
| `system` | No | Up to 100,000 characters |
| `metadata` key | No | At most 64 characters |
| `metadata` value | No | At most 512 characters |

`metadata` also tops out at 16 key-value pairs, so a sheet with 25 extra columns cannot map one column to each pair. Rows with a blank name need fixing before import, because `name` has a one-character minimum. A blank description or system prompt cell can simply be left out of the body.